An engineering director wants contractors limited to a smaller set of Claude models than staff engineers, with different Claude Code settings for each crowd. So far she has relied on emailed instructions and trust.

The Claude apps gateway, a self-hosted service between Claude Code and the model provider, ties both controls to groups in the company's identity provider (IdP). The two controls work in different places. Model access is enforced server-side, by the gateway: for sessions signed in through `/login`, a request for a model that the policy doesn't grant returns 400, and the `/model` picker is filtered to the policy's `availableModels` allowlist.

Managed settings take another route. The gateway delivers them per IdP group, and the Claude Code CLI applies them at the managed settings tier. Her administrator maps the contractor and staff groups to their own allowlists and policies.